**Q: What makes a good opening line to a contact, according to the Common Room plugin? Any examples?**

The Common Room plugin's Contact Signals Interpretation Guide names four traits of a strong conversation starter: it references something specific, shows homework, opens a door without forcing one, and connects to value. It gives two templates, with bracketed placeholders to fill in. One builds on the contact's community question:

"I saw your question in the community about [topic] — we just released a feature that addresses exactly that. Would it be useful to walk through it?"

The other builds on a jump in the team's usage of a feature:

"Your team's usage of [feature] jumped last month — curious if you're running into [common blocker] at that stage."